Say your Rust application wants to opt in to the context management beta of the Claude API. With the Anthropic Rust SDK (in beta), the user turn is written as `BetaMessageParam::user(...)`, since beta calls use the types in `anthropic::types::beta`. The beta is named on the builder with `add_beta()`, and the call starts from `client.beta()`:

```rust
let params = MessageCreateParams::builder()
    .model(Model::ClaudeOpus5_6)
    .max_tokens(1024)
    .messages([BetaMessageParam::user("Hello, Claude")])
    .add_beta(AnthropicBeta::ContextManagement2025_06_27)
    .build();
let message = client.beta().messages().create(params).await?;
```